**Q: Inventors often tell me "it hasn't been disclosed" and then forget something. What does the invention-intake skill ask about to catch that?**

For its bar-date screen, the `/ip-legal:invention-intake` skill in Anthropic's claude-for-legal ip-legal plugin has Claude ask specifically about six things. Papers submitted to journals or conferences come first: submission is not publication, but the journal's policy and any posted preprints need checking. Next are talks at conferences, meetups or internal company events open to non-employees, and posts to public repos, blogs, social media or forums. The list also covers product releases, even in limited beta; sales activity, including quotes, RFP responses and offers for sale; and disclosures to investors or board members who are not under NDA.